When a whole room shares one API key's rate limit, the README of the "Ship Your First Managed Agent" workshop points to `claude-haiku-5-5` for the investigators, saying they are faster and cheaper on it. The swap can leave the incident commander on `claude-opus-5-5`, the model all agents in the workshop start with, because the model is set per agent. Both choices are made in `.env`, where the investigators' model is read from `SRE_INVESTIGATOR_MODEL` and the commander's from `SRE_COMMANDER_MODEL`.